`actor`, `type`, `id`, `created_at`, `organization_id` and `organization_uuid` are shared by the platform vault, webhook endpoint and workspace activity objects that the Claude Compliance API returns from `GET /v1/compliance/activities`. The `actor` is an APIActor, a UserActor, an UnauthenticatedUserActor or one of 9 more actor types. The other five fields are optional, and `organization_id` and `organization_uuid` can also be null.